**How do multi-value filters go in the URL for the Claude Enterprise spend limit endpoints?**

*My HTTP wrapper offers three array styles and I don't know which to choose.*

Choose the bracket style. List query parameters in the Spend Limits API repeat the parameter name, with `[]` appended, once for every value. Two member IDs look like this:

```text
user_ids[]=user_01AbCdEfGh&user_ids[]=user_01JkLmNoPq
```

A third ID would be a third `user_ids[]=` pair joined with `&`. The other list filters, `period[]`, `status[]` and `actor_ids[]`, follow the same notation. If you're also paginating, keep these values the same across the whole sequence, because a cursor used with changed filters is rejected with a 400.